**New admin here. When I give different teams different models and settings in the Claude apps gateway, where is each one actually enforced?**

Both controls follow your identity provider (IdP) groups, but they take effect in different places.

Model access is enforced server-side, by the Claude apps gateway itself. A Claude Code session signed in through `/login` that requests a model its policy doesn't grant gets a 400 response.

Managed settings, the administrator-defined Claude Code settings, work in two steps. The gateway delivers the policy for the developer's IdP group, and the Claude Code CLI then applies it at the managed settings tier. So the gateway server decides which models a group can reach, while the CLI is what applies that group's settings.